**Code review: a Claude helper in a .NET service**

The pull request adds a method that calls the Claude API through the Anthropic C# SDK. Three comments follow.

**1. A second client just for one slow call.** The draft constructs another `AnthropicClient` to get a different timeout and base URL. `WithOptions` covers this case. It can be called on a client or on a service, shares the connection and thread pools already in place, and leaves the original untouched, so other callers are unaffected. Its lambda can return a copy of the options made with a `with` expression (`parameters` is the method's `MessageCreateParams`):

```csharp
var message = await client
    .WithOptions(options =>
        options with
        {
            BaseUrl = "https://example.com",
            Timeout = TimeSpan.FromSeconds(42),
        }
    )
    .Messages.Create(parameters);
```

**2. Treating the response as plain text.** The draft expects `message.Content` to be a string. It is a set of content blocks. Iterate over them and test each with `TryPickText`, which provides the text block when there is one:

```csharp
foreach (var block in message.Content)
{
    if (block.TryPickText(out var textBlock))
    {
        Console.WriteLine(textBlock.Text);
    }
}
```

**3. The package reference.** The project file pins `Anthropic` at a 3.X version, and that is a different library. Releases up to 3.X under that name were the community-built tryAGI SDK. The official Anthropic SDK occupies the name from version 10 onward, so this code needs 10 or later. A project that deliberately stays on the former client has to reference `tryAGI.Anthropic`, the name it moved to.